The head of legal at a consulting firm has a single term that ends a deal whenever a client insists on it. He wants that term caught at the start of every client contract review, ahead of smaller wording issues.

Anthropic's commercial-legal plugin, published in the claude-for-legal repository, reserves a place for it. The practice profile written by the cold-start interview has a sales-side playbook, which applies when the company is the vendor, and one of its subsections is called "The one thing." It holds the deal-breaker the user named for sales-side deals, and it is the first thing every sales-side review checks.

He names the term during the interview. If it changes, he edits the text under this heading in `~/.claude/plugins/config/claude-for-legal/commercial-legal/CLAUDE.md`, which every skill reads before doing anything:

```markdown
#### The one thing
```